**What is PlaceCall in the Claude marketplace?**

PlaceCall is a plugin listed in the Claude marketplace on claude.com, and its job is making phone calls to US businesses with an AI caller. The listing gives a few typical errands: booking a table, an appointment or a restaurant reservation, or simply asking the business a question. You stay involved at both ends of the process. Before anything is dialed, you confirm the call, and once it has finished, you get back what the business said.